**Q: I'm reading `distinct_session_skill_used_count` from every product object in the skill usage data, but there's no such key for chat. Bug?**

That is expected, because chat uses a different field name. In the response of the Claude API's Get Skill Usage endpoint (`GET /v1/organizations/analytics/skills`), `chat_metrics` counts conversations with `distinct_conversation_skill_used_count`. The `claude_code_metrics` and `cowork_metrics` objects count sessions with `distinct_session_skill_used_count`:

```json
{
  "chat_metrics": { "distinct_conversation_skill_used_count": 0 },
  "claude_code_metrics": { "distinct_session_skill_used_count": 0 },
  "cowork_metrics": { "distinct_session_skill_used_count": 0 }
}
```

Read the conversation field for chat, and read the session field for Claude Code and Cowork. The endpoint serves organizations on a Claude Enterprise plan and needs an API key with the `read:analytics` scope.